**We've shipped plenty of job pipelines, and my read is that Zoom's scribe-quickstart isn't something to model retries and storage on. Am I being unfair to it?**

Your read matches the warning in the Samples Validation reference, part of the Scribe skill in the Zoom plugin for Claude. It describes the `scribe-quickstart` sample as an app demo, not a complete production reference, and names three areas where that applies: job retry policy, durable queues and transcript storage. The reference still draws useful details from the sample, such as its batch helper routes and its single `generateJWT()` helper, but for those three concerns you should not expect the quickstart to supply a complete production design.